**Q: When a link spawns a second tab that Claude never requested, must I mark the new one as active?**

Only if your executor switched to it. With the browser use tool (`browser_toolset_20260801`), `"active": true` goes on whichever tab you left active. Return the click's acknowledgment together with a `browser_state` block that lists all tabs and names the opened one:

```json
[
  { "type": "text", "text": "Clicked element ref_5." },
  {
    "type": "browser_state",
    "tabs": [
      { "tab_id": "tab-1", "title": "Documentation", "url": "https://example.com/docs", "active": true },
      { "tab_id": "tab-2", "title": "Pricing", "url": "https://example.com/pricing" }
    ],
    "state_changes": [{ "type": "tab_opened", "tab_id": "tab-2" }]
  }
]
```

Without this report, Claude would have to call `list_tabs` to find the tab. If the call failed, there's no `tab_opened` entry, since error results carry no `browser_state`. The tab just appears in `tabs` on the next successful result.